**Q: If my MCP tool returns structured data, what goes in `content`? It feels like there's nothing left to put there.**

You can put the same data there as serialized JSON. The example `CallToolResult` with structured content in Model Context Protocol (MCP) version 2026-07-28 carries its weather data twice, once as a JSON string in a text block and once as `structuredContent`:

```json
{
  "resultType": "complete",
  "content": [
    {
      "type": "text",
      "text": "{\"temperature\": 22.5, \"conditions\": \"Partly cloudy\", \"humidity\": 65}"
    }
  ],
  "structuredContent": {
    "temperature": 22.5,
    "conditions": "Partly cloudy",
    "humidity": 65
  }
}
```

The `content` array is the required, unstructured result of the `tools/call` request, and `structuredContent` is the optional structured form. Both hold identical values here: temperature 22.5, conditions "Partly cloudy" and humidity 65.